To choose between on and off for the Compliance API in the Anthropic Terraform provider, a configuration names a nested attribute and gives it an empty object. On is written `state = { enabled = {} }` and off is written `state = { disabled = {} }`. The braces stay empty because these two attributes define no fields. Both are optional attributes nested under the `state` argument of the `anthropic_compliance_settings` resource.